**`updates_published_plugin_id`**

`updates_published_plugin_id` is an optional, nullable string on the `org_library_submission_created` activity in the Compliance API feed (`GET /v1/compliance/activities`). That activity records a member submitting their own skill or plugin for publication into the organization library. The field names the existing library entry that the submission proposes to update. When the submission is for a new entry, the field is unset.